**How does compaction on Claude Opus 5.6 treat something my system prompt marks "don't reveal"?** *It's a guessing game, and the system prompt holds the secret word.*

With threshold compaction (the Messages API's beta `compact_20260112` edit, header `compact-2026-01-12`), the default summarization prompt on Claude Opus 5.6 and Claude Sonnet 5.6 covers this case in three ways. It tells Claude to omit values that your system prompt or system messages say not to reveal, to retain the rule protecting each value, and it permits the summary to include whatever the user shared.

Setting `instructions` discards that default, so repeat those three directions in your own prompt. Neither prompt is a guarantee: the secret word can still end up in the summary, so keep the summary away from players.